While drafting an Admin Console deployment of Claude Desktop on 3P (third-party), a platform engineer at a game studio assumes that her API secret can travel the same way as her region and base URL settings.

Four Connection keys that hold an API key or token differ from most of their category. They carry no Admin Console badge, the mark that shows a key also works with that kind of deployment:

- `inferenceGatewayApiKey` (Gateway API key)
- `inferenceAnthropicApiKey` (Claude API key)
- `inferenceBedrockBearerToken` (AWS bearer token)
- `inferenceAnthropicAwsApiKey` (AWS API key)

She should plan on one of the standard routes for these. Unless a label in its entry says otherwise, a key can be set in an MDM (mobile device management) profile or the local configuration file, or returned from a bootstrap server.